# IDs that start with `tkey_`

The prefix `tkey_` marks the ID of a project tag key, a tag key that an organization defines in claude.ai. To fetch that key through the Claude API's beta Admin API for project tags, which serves eligible Claude Enterprise organizations, put the ID string at the end of the URL `/v1/organizations/apps/project_tag_keys/` and send a GET request. That final segment is the path parameter `project_tag_key_id`, the only path parameter that Get Project Tag Key takes.